Kristy Crabtree of the International Rescue Committee (IRC) explained to Anthropic why frontline health data is hard to work with where the IRC operates. Ministries of health are organized differently from country to country, some more top-down and some more local. What they track could be static, or could change rapidly depending on who is in leadership at a local, subnational or national level. Even within one country, she said, the IRC has no chance of changing all the indicators a Ministry of Health collects or its means of collecting them.